**Claude Security: What It Does and Where It Came From**

Claude Security is an Anthropic product that examines code for security flaws. On April 30, 2026, Anthropic announced on the claude.com changelog that the product was available in public beta for Enterprise, open to every Claude Enterprise organization. The announcement summed up the offer in one line: "Scan your code for vulnerabilities and get proposed fixes, now open to every Claude Enterprise organization."

The product does two connected jobs. First, it scans codebases for vulnerabilities, meaning weaknesses in the code that create a security risk. Each problem that it reports is called a finding. Second, it drafts a targeted patch for what it finds, which is a code change aimed at that particular problem. A team therefore receives a proposed fix along with each finding, and the fix is presented for the team to review. The example finding page shown with the announcement carried a Critical severity rating, a description of what Claude found, and an explanation of how to fix it.

Claude Security had an earlier name. Before the public beta, it was offered as a limited research preview called Claude Code Security. The two names refer to the same product at different stages: Claude Code Security was the limited preview, and Claude Security is the name used for the public beta that Anthropic announced on April 30, 2026.